**Q: I've always treated the 1.1x US rate as a Messages API thing. Claude Managed Agents sessions are exempt, right?**

They aren't exempt. Claude Managed Agents lets you pin the geography that serves model requests by setting `inference_geo` in an agent's model configuration. When that pin is `"us"`, model requests in sessions running the agent are priced at 1.1x the standard rate. This is the same multiplier that applies to US-only Messages API requests on Claude 4.6 and later models.

For example, session model requests worth $50 at standard rates come to $55 under a `"us"` pin. The pin can be overridden per session at session creation, and an agent with no pin follows the workspace's default inference geo on each request.